Directions on how to use a skill, and how to use the scripts, references and assets bundled with it, belong in the Markdown body of the skill's SKILL.md file, below the YAML frontmatter. Information about when to use the skill goes in the frontmatter `description` field instead, since the body loads only after the skill has triggered. This division of content comes from skill-creator, Anthropic's skill-writing guide for Claude, found in the financial-analysis vertical plugin of the anthropics/financial-services repository on GitHub.